**Getting an estimated cost for a Claude Agent SDK query**

For a quick view of what a `query()` call has cost during development, the Claude Agent SDK computes an estimate on the client and attaches it to the result message. The amount covers every request/response step completed so far, plus what the session spent earlier when the call is a resumed one. It's found in `total_cost_usd`, on `ResultMessage` in Python and on `SDKResultMessage` in TypeScript. Since it can differ from the amount actually billed, it serves approximate budgeting, and it's unsuitable for charging end users or driving financial decisions.